A Word field that points to another file, an Excel formula that references a second workbook, a link, and a file embedded in a presentation have one thing in common: blocking a Microsoft Purview label for Claude does not cover them. Embedded and linked content is one of the stated gaps in sensitivity label blocking for Claude for Excel, PowerPoint, Word, and Outlook. That feature, on Enterprise plans for members signed in with a Claude organization account, otherwise stops Claude from reading documents and email that carry a blocked label.